**The `staggered` release channel**

`staggered` is the slower value of Claude Desktop's `releaseChannel` key in third-party (3P) deployments. Devices on it typically trail the default `stable` channel by 7-14 days. Usually once a week, Anthropic takes a tested release from `stable` and marks it as the new `staggered` release, though urgent fixes may be released sooner. The lag covers features and fixes alike, security fixes included. The channel setting has no effect on Linux or on Microsoft Store installs.